`Prompt cache (main)` is a line that Claude Code v2.1.251 or later adds to the Session block of `/usage` after the main conversation's first API response. It summarizes prompt cache use: the request count, the share of input tokens served from cache, cache misses, and whether the cache is warm right now.

```text
Prompt cache (main):   14 requests · 91% of input tokens from cache · 2 misses (last 6m 10s ago, 310.2k tokens re-cached) · 1 expected rebuild (compaction or tool-result clearing) · warm (1h TTL, last activity 40s ago)
```

It covers the main conversation only, not subagents, and `/clear` resets it with the rest of the block.